**I've run PulseAudio on servers for years. For a headless Zoom Meeting SDK app, I believe the Zoom plugin's script makes both the fake speaker and the fake mic from null sinks. Do I have that right?**

Yes. The script is `setup-pulseaudio.sh`, from the Meeting SDK Linux reference in the partner-built Zoom plugin (anthropics/knowledge-work-plugins), and it prepares audio for headless operation. It first starts the PulseAudio daemon with `pulseaudio --start --exit-idle-time=-1`. It then runs `pactl load-module module-null-sink` twice: once with `sink_name=virtual_speaker` for the virtual speaker and once with `sink_name=virtual_mic` for the virtual microphone. Each device also gets a description, "Virtual_Speaker" and "Virtual_Microphone".

```bash
# Start PulseAudio daemon
pulseaudio --start --exit-idle-time=-1

# Create virtual speaker
pactl load-module module-null-sink sink_name=virtual_speaker sink_properties=device.description="Virtual_Speaker"

# Create virtual microphone
pactl load-module module-null-sink sink_name=virtual_mic sink_properties=device.description="Virtual_Microphone"
```